Building an agent without writing software takes three steps at the legal document delivery company ABC Legal: clone the repository, copy a starter template, and describe the agent's job to Claude Code, which hands back the config, prompt, credential store and memory. Every agent has a folder of its own holding a JSON config file, a Markdown system prompt, deployment scripts and operational documentation, and deployment happens automatically when a change is merged into main. This workflow comes from ABC Legal's starter kit for Claude Managed Agents.